Asking a Claude Managed Agents agent a question from a terminal means delivering an event to its session. The prompt is wrapped as a `user.message` event whose `content` array contains a `text` block, and the target session is identified by the `id` printed earlier by `ant beta:sessions create`. In the `ant` CLI, the command that carries the event is `ant beta:sessions:events send`:

```bash
ant beta:sessions:events send --session-id <session_id> \
  --event '{type: user.message, content: [{type: text, text: "Summarize the benefits of type safety in one sentence."}]}'
```